**Identifying MCP Registry records**

Server name and version are the identifiers that consumers should use for records in the MCP Registry, the preview registry of Model Context Protocol servers. The remote URL is unsuitable, because a URL lookup may match multiple server names, each carrying its own metadata, headers, and template variables. Consumers should not merge those configurations, and should not infer publisher ownership or endorsement from a shared URL.